Claude read the docs-site repository, found the broken link Mateo described, and wrote a fix. The push then failed with a 403 from GitHub. When a 403 lands on a push, pull request, or comment in Claude Tag, the repository's level is a check to make.

Mateo's admin opens the channel's page from the **Channels** tab in **Organization settings > Claude Tag** and looks at its **Claude's access** table. The repository is marked **Read-only**, a level that lets the Claude GitHub App clone and read but blocks those three actions.

To let Claude write, an Owner or Claude Tag admin selects **Read and write** in the place where the level was set. That is either the bundle that holds the repository or the place's **Access** column on the GitHub page under **Claude's connectors**.